**Worked example: computing "all three" in the Binder Gauntlet screen**

The screen in the Binder Gauntlet skill (anthropics/life-sciences) reports interface confidence as ipSAE (Dunbrack, 2025), using the lower of the two chain directions. Fast ESMFold2, full ESMFold2 and Protenix each run five seeds and keep the best, and "all three" is their mean. The values below come from the skill's PD-L1 back-test, in which binders were folded from sequence alone with no similarity filter.

*Agreement.* The de novo binder DBL2_02 scored 0.81, 0.78 and 0.84, which average to 0.81. Avelumab's single-chain variable region (Fv) reached a similar level, 0.83 as heavy–linker–light and 0.82 in the reverse order, and BMS-936559's Fv scored 0.64 and 0.68.

*Disagreement.* DBL1_03, another known de novo binder, scored 0.02, 0.66 and 0.33, giving a mean of only 0.34.

*One high program on a negative.* Top7, a presumed non-binder, scored 0.17, 0.11 and 0.44, for a mean of 0.24. That was the highest among the presumed non-binders, ahead of the anti-EGFR adnectin (0.22), the anti-HER2 DARPin H10-2-G (0.16) and brolucizumab single-chain Fv (0.15); the others were at 0.06 or below. Protenix produced the largest single values on negatives: 0.44 for Top7, 0.42 for brolucizumab and 0.33 for the adnectin.

*What best-of-five hides.* Natural PD-1 scored 0.81, 0.82 and 0.85, averaging 0.83, but Protenix's 0.85 came from one seed while four seeds gave 0.01. Protenix's avelumab values rested on two seeds and one seed in the two orientations, and its BMS-936559 light–linker–heavy value on one. By contrast, both ESMFold2 configurations placed every binder they recognised on all five seeds.